"UGC video" is an ambiguous request, according to the `quickdesign` skill for Claude. It can mean a spoken creator clip that is script-driven, with voice and lip-sync. It can also mean a motion-only beat, such as an OOTD (outfit of the day) reveal, b-roll, or animated stills with text overlays added in post. The skill regards both as legitimate creative formats and tells Claude to surface the speech-or-silent choice instead of picking one silently.